# Briefing: Social Studies Rules in `k12-lesson-differentiation`

**What it is.** `k12-lesson-differentiation` is one of four agent skills included with Claude for Teachers, published in Anthropic's GitHub repository anthropics/k12-teacher-skills. It adapts an existing lesson into below, at and above proficiency-level versions. For social studies requests it loads `references/social_studies.md`, which contains the subject's differentiation pedagogy and eight rules to be applied to every differentiated lesson.

**What it produces.** Rule R1 fixes the output structure at 1 cohesive teacher-facing differentiation plan and 3 student-ready worksheets. The plan covers all levels in a single document, and the worksheets hold student content only. The alternative, 3 per-level lesson plans that each blend teacher notes with student material, is called the hybrid pattern and is named as a failure mode never to produce.

**What stays constant.** Under rule R2, standard scope preservation, each level addresses the original standard with all of its elements in play, including the hard cases. The stated rationale is that the toughest cognitive demand of a standard is what below-level students most need to encounter with scaffolds, so it should not be the part that gets dropped.

**What the supports rest on.** Rule R3 grounds below-level scaffolds in prerequisites. According to the file, the Learning Commons Knowledge Graph, the connector that gives Claude access to academic standards, does not supply explicit prerequisite mappings for social studies as it does for math. The skill fills that gap with two stable defaults that apply to nearly every social studies lesson. One is content vocabulary. The other is sourcing (asking who produced a document, why, and under what conditions), treated as a routine that has to be taught.